Two graduate students in an astronomy lab, Leila and Sam, write analysis scripts with Anthropic's coding tool. Neither has touched the model setting, and they want to know which model they get when they leave it alone.

In Claude Code, the answer changed with the Claude Opus 5.5 release. Anthropic announced that Pro and Team Standard plans now default to Opus. A default is the model used when the person has not chosen one. Leila pays for Pro herself and Sam has Team Standard through the lab, so both are covered by the change and both get Opus by default in Claude Code. The announcement names those two plans and that one product. The same release also raised five-hour usage limits on Pro, Max, Team, and seat-based Enterprise plans.